Every day, an engineer on a newsroom's transcript-tagging pipeline copies SPIRE's freshly rotated signing keys into the Anthropic configuration by hand, because the team's key endpoint is not public. The pipeline uses Workload Identity Federation with the Claude API, and its federation issuer holds an inline JSON Web Key Set (JWKS).

This chore can be automated without exposing a public discovery endpoint. Configure a BundlePublisher plugin on SPIRE Server, choosing `aws_s3`, `gcp_cloudstorage`, or `k8s_configmap`, and set:

```text
format = "jwks"
```

The plugin pushes the JWT signing keys to external storage on every rotation. The second half is the team's job: take the published keys and update the federation issuer's inline keys through the Anthropic Admin API, adding new keys before workloads present them and removing superseded ones after their tokens expire.